A platform engineer is estimating the setup work for a new coding assistant. He has added a line to his plan for cataloguing the whole repository in advance and keeping that catalogue fresh, and he wants to know how much time to allow for it.

With Claude Code, he can remove that line. Anthropic explains that Claude Code doesn't require a codebase index to be built, maintained or uploaded to a server. It operates locally on the developer's machine and finds its way around the way a software engineer would. It traverses the file system, reads files, uses the text-search tool grep to find exactly what it needs, and follows references across the codebase. Setup effort still matters elsewhere: Anthropic says the quality of that navigation depends on how well the codebase is set up with context, such as CLAUDE.md files and skills.